**Bug ticket: Claude API requests fail after a tool was renamed**

*Reported behavior.* A data-analysis agent on the Messages API stopped working after its client-side code runner was renamed from `run_code` to `exec_python`. Every request now fails with an error.

*Root cause.* The web fetch tool definition uses `url_sources`, the optional parameter that limits where fetchable URLs may come from. Its filter still names `run_code`. Every `tool_reference` name in a filter has to match a tool in the request's `tools` array, or the request fails. The kind of tool matters too: `client_tool_results` filters name client tools, while `server_tool_results` filters name a server tool, `web_search` or `web_fetch`.

*Fix.* Restore the name so the filter and the tool agree:

```json
{
  "tools": [
    {
      "type": "web_fetch_20260318",
      "name": "web_fetch",
      "url_sources": {
        "client_tool_results": {
          "type": "except",
          "tools": [{ "type": "tool_reference", "name": "run_code" }]
        }
      }
    },
    {
      "name": "run_code",
      "description": "Run Python code and return its output",
      "input_schema": {
        "type": "object",
        "properties": { "code": { "type": "string" } },
        "required": ["code"]
      }
    }
  ]
}
```

This filter keeps URLs printed by the runner from becoming fetchable.

*Follow-up items.*

1. The team plans to add a shell tool. Under `"except"`, any tool added to `tools` afterward counts as a URL source. Under `"only"`, a new tool does not count, so switching to `"only"` would keep the shell tool out until someone lists it.
2. Excluding `run_code` leaves the other client tools as sources, and they can return Claude's text too, for instance in an error message that quotes it. If no client tool needs to supply links, use `"client_tool_results": {"type": "none"}`, which excludes them all.